**Q: What happens if we skip the MCP refresh token guidance for now?**

Your implementation stays functional, but it may behave suboptimally. That is the assessment in SEP-2207, "OIDC-Flavored Refresh Token Guidance," a Final Model Context Protocol (MCP) proposal created on 2026-02-04. It names two possible outcomes for implementations that don't follow it: missing refresh tokens and unnecessary token issuance. A client that never requests the `offline_access` scope, for example, may get no refresh token from an Authorization Server that issues them only on explicit request. The proposal's motivation ties inconsistent behavior of this kind to frequent re-authentication for users. Since the SEP is a historical record, verify present-day obligations in the current MCP specification before deciding to skip anything.